# Questions and answers: Claude Code tool calls that were blocked or skipped

**Claude couldn't change a setting because `permissions.blockWritesOutsideWorkingDirectories` is on. How do I change it?**
Edit the settings file by hand. While that option is on, Claude Code keeps Claude from writing its settings files.

**Can I give Claude that ability back?**
Yes. Take `permissions.blockWritesOutsideWorkingDirectories` out of each settings file where it appears, then restart Claude Code. Both steps are part of the fix.

**Why was a plain `.json` file blocked as a settings file?**
One cause is a `managed-settings.d/` folder whose destination Claude Code can't determine. In that state, with the option on, every `.json` file counts as a settings file. Have your administrator inspect the folder.

**I approved a shell command, Claude Code restarted, and the command never ran. What happened?**
Claude got the result `This call was not run. Claude Code could not confirm that the shell is back in the directory where it was approved.` The directory may have been deleted or replaced, may be outside the one where the session began, or may be one Claude Code needs approval to enter or isn't allowed to examine. The message may say instead that Claude Code doesn't track that directory across a restart in a session that has been in a worktree.

**Do I need to rerun it?**
Let Claude continue. The message instructs it to `cd` to the intended directory and call again, so respond if a new approval prompt appears.

**Why did reading an image from a pipe fail?**
For a pipe or device, the Read tool stops after more than 128 MB arrives and reports `Cannot read this as an image`. Supply a regular image file.